To lower a Claude app's cost at equal-or-better quality, a team with an eval needs an order for testing models and effort levels. The first test is low effort on the highest new-generation tier that is plausible on cost. Passing leads to the next tier down, failing leads to more effort, and the current best passing cell's cost rules out pricier cells. Two cells sit outside the grid: the old model at low effort, run beforehand as the round-0 diagnostic, and the frontier tier at low effort, reserved as the on-fail extension. Together these moves form the model × effort walk.